**Decision guide: has the firm seen this company before?**

One of the phrases that triggers the `deal-sourcing` skill is "check if we've seen this company". The others are "find companies", "source deals", "draft founder email" and "outreach to founder". The skill belongs to the private-equity plugin in Anthropic's anthropics/financial-services repository, and it handles the question of prior contact in a step called CRM Check, which comes before any outreach and looks at whether the company or founder already exists in the firm's CRM, its record of relationships.

**Gather the evidence.** The skill has Claude do four things:
- search the user's Gmail for earlier correspondence with the company or the founder
- search Slack for internal mentions of the target or prior discussions about it
- ask the user directly: "Have you or your team had any prior contact with [Company]?"
- flag existing relationships, prior passes or known context

**Assign a label to each company.**

| What the check shows | Label | Added detail |
|---|---|---|
| No prior contact | "New" | None specified |
| Prior correspondence found | "Existing" | A summary of the correspondence |
| Evidence of a prior pass | "Previously Passed" | None specified |

**Decide who gets a draft.** In the skill's example interaction, where a user asks for founder-owned industrial services companies in Texas, the assistant drafts personalized outreach emails for the companies marked "New" and then presents the drafts to the user for review before sending.